A command-line tool built on the Claude API may need to tell its user whether the key itself is bad or whether the key is missing a permission for this request. The Anthropic Python SDK separates those cases by exception type. Missing permissions surface as `anthropic.PermissionDeniedError`, and an invalid key surfaces as `anthropic.AuthenticationError`. Wrapping the call in `try`/`except` with one handler for each gives two distinct messages.

```python
try:
    message = client.messages.create(
        model="claude-opus-5-6",
        max_tokens=1024,
        messages=[{"role": "user", "content": "List three rivers"}],
    )
except anthropic.PermissionDeniedError:
    print("This key is missing a permission the request needs")
except anthropic.AuthenticationError:
    print("This key is not valid")
```